Pull requests at a parking-meter app vendor range from two-line fixes to refactors touching half the repository. The team wants one lead agent that sends reviews and tests to two existing agents and goes parallel for wide changes.

Claude Managed Agents (beta) handles this with a coordinator that has a roster for delegation and dynamic workflows for many-piece work. In Python:

```python
orchestrator = client.beta.agents.create(
    name="Engineering lead",
    model="claude-opus-5-6",
    system="You coordinate engineering work. Delegate code review to the reviewer and test writing to the test agent. For a change across many files, start a workflow run that reviews them in parallel.",
    tools=[{"type": "agent_toolset_20260401",
            "default_config": {"permission_policy": {"type": "auto"}},
            "configs": [{"name": n, "enabled": False} for n in ("web_fetch", "web_search")]}],
    multiagent={
        "type": "multiagent_20261001",
        "subagents": {
            "type": "enabled",
            "predefined_agents": [
                reviewer.id,
                {"type": "agent", "id": test_writer.id, "version": 4},
                {"type": "self"},
            ],
            "inline_agents": {"type": "disabled"},
        },
        "workflows": {"type": "enabled", "predefined_agents": [reviewer.id],
                      "inline_agents": {"type": "disabled"}},
    },
)
```

The reviewer entry references its latest version, the test writer stays at version 4, and `self` allows copies of the lead. Disabling `inline_agents` twice keeps delegation and runs on listed agents instead of self-defined ones. Sessions should get a `budget`. Amazon Bedrock does not accept this type.